**What's the Claude Console actually for?**

*Saw the name mentioned in a team chat and nodded along.*

The Claude Console is a place to craft prompts for Claude and test them, and it runs directly in your browser. You reach it at https://platform.claude.com/. A typical use is to write a prompt there, see how Claude responds, and revise the wording before the prompt goes into an application.

Don't mix it up with claude.ai (https://claude.ai), which is where people go to chat with Claude. When a prompt works and you want to send it from code, the Quickstart at platform.claude.com/docs/en/get-started shows how to make a first API call in minutes.